Aisha's personal Claude account closed last week, around the time she started at a design agency. She has just found the email with a link to her data, and the link has expired. Her instinct is to request the download again.

That route isn't available here. Normally an expired Claude data export link is replaced by repeating the export, but when the link was emailed because a personal account closed, the export can't be repeated.

Aisha should contact Support soon, which is also the step to take if such a link simply won't open. Timing matters because the export can't be sent again once the account's data is deleted. An owner of her organization may need to reach out to Support on her behalf.